**What the opening slide of a strip profile must contain**

Exactly 4 equal quadrants, placed under a title section that states company name, ticker and industry, form the required structure of a strip profile's opening slide. Paragraphs are excluded in favor of bullets limited to 1 line each, and the financials appear either as a table or as a chart, never as both together. A strip profile is a company profile for pitch books, and these requirements come from the first-page quality checklist of fsi-strip-profile, a skill in Anthropic's investment-banking plugin in the anthropics/financial-services repository.